# Running, idle, terminated: the states of a session thread

Every agent in a multiagent session of Claude Managed Agents (beta) works in a session thread, and lifecycle events on the session-level stream describe where that thread stands.

A thread first becomes visible through `session.thread_created`, which carries its `session_thread_id` and `agent_name`. When it begins activity, `session.thread_status_running` follows. When its agent stops and awaits input, the stream shows `session.thread_status_idle`, whose `stop_reason` says why. One such reason is `requires_action`: the agent needs something from the client, such as permission for a tool call or a custom tool's result.

Termination is a different condition. After `session.thread_status_terminated`, the thread takes no more input. This happens, for example, when the thread was archived or hit an unrecoverable error. An advisor thread also terminates once its consultation is over.

Archiving is the client's way to retire a thread, and the current state decides what it takes:

- **Idle:** the archive call succeeds.
- **Waiting on `requires_action`:** this counts as idle, so no preparation is needed.
- **Running:** an interrupt must come first.

In Python, with `client`, `session` and `thread` already defined, the interrupt looks like this:

```python
client.beta.sessions.events.send(
    session.id,
    events=[{"type": "user.interrupt", "session_thread_id": thread.id}],
)
```

Leaving out `session_thread_id` interrupts every non-archived thread in the session, the primary included. Naming a terminated thread returns a 400 error.

Threads of a workflow run follow separate rules. A workflow is a program that the primary thread's agent writes and the server runs. The server archives a run's threads on its own, the client cannot archive them while the run is open, and an interrupt that names one of them stops nothing.